CA fingerprint records, made before removing one Claude Enterprise MCP tunnel install, have special cases. For an added Docker Compose host, record each fingerprint of the first host whose certificate it uses. For an install partway through a certificate authority (CA) replacement, take the old CA's fingerprint from your records plus any new one that the command prints. The records also include a CA that is still served after a return to the old CA, or by an install that prints nothing.